**Non-conforming bids in `bid-comparability.md`**

The bid-comparability reference of the supplier-quote-request skill in Claude for Manufacturing holds that "A required format that carries no consequence is a suggestion." It therefore has the quote request state plainly that a bid returned in a different shape will be sent back for restatement, not normalised on the buyer's side. The reference says that most suppliers comply immediately, since the request is reasonable and the alternative costs them time too.